**Pinning the Claude pane in Outlook**

Pinning the Claude pane keeps Claude for Outlook open when you switch between emails. It is the fix for the problem where Claude stops after you select a different message. The order matters: pin the pane first, and send your request afterward. For example, pin it before asking for a summary of a long thread if you plan to click into another email while Claude works.